**Q: I want my script in the email-agent demo to react to incoming mail. How do I declare which event it handles, and what else goes in its config?**

Set the `event` field of the listener's `ListenerConfig`. A listener is an event-triggered TypeScript script in the email-agent demo (anthropics/claude-agent-sdk-demos). The example config in the demo's UI State and Components Specification fills in five fields: `id`, `name`, `description`, `enabled` and `event`. It belongs to the Finance Email Tracker, which automatically tracks expenses and income from emails:

```typescript
export const config: ListenerConfig = {
  id: "finance_email_tracker",
  name: "Finance Email Tracker",
  description: "Automatically tracks expenses and income from emails",
  enabled: true,
  event: "email_received"
};
```

For incoming mail, follow this example and use `event: "email_received"` together with `enabled: true`.